**Code review nit: our Linked billing helper reopens the client assertion file before every call to `auth.claude.com`. Should I hoist that read into a module-level constant?**

**Answer:** Leave the read where it is. The file that `CLIENT_ASSERTION_FILE` names holds the client assertion, a JWT from your identity provider for your app's **Expected audience**, and that JWT rotates. A constant filled once at import time would keep the earlier token after the file's contents change.

Anthropic's sample code for Linked billing, which is in beta on the Claude API, reads the file for each request to `auth.claude.com` for this reason. Keep this file separate from the federation JWT's file in `ANTHROPIC_IDENTITY_TOKEN_FILE`, since the two tokens usually need different audiences.